**Porting a retrieval app from the Messages API to Managed Agents**

A support bot built on the Claude Messages API may look up help articles first and paste them into the user's turn, with no tool involved. That design relies on top-level `search_result` blocks, meaning citable text blocks placed straight in a user message. It doesn't carry over unchanged to Managed Agents, where tool results are the only accepted location. The articles have to be returned by a tool instead, with `citations.enabled` set to `true` on every block. Expect one more difference: citations are absent from `agent.message` events.